To join a meeting through the React Native wrapper of the Zoom Meeting SDK, an app must supply two fields, `meetingNumber` and `userName`. It may also add `password`, `vanityID`, or any of four tokens: `zoomAccessToken`, `webinarToken`, `joinToken` and `appPrivilegeToken`. The Zoom plugin in Anthropic's knowledge-work-plugins repository presents these fields as highlights of the join config, which goes to the `joinMeeting` method.

```ts
// Required: userName, meetingNumber
joinMeeting(config): Promise<number>
```